**Do I need Google API credentials before Claude Code can write into my Google Doc? I assumed I'd have to wire up an API first.**

No API setup is involved. Claude Code's Chrome integration, which connects Claude Code to the Claude in Chrome browser extension, edits the document through your browser. Claude shares the browser's login state, so it can reach sites you're already signed into. Start a session with `claude --chrome` and point Claude at the document URL:

```text
Draft a project update based on the recent commits and add it to my
Google Doc at docs.google.com/document/d/abc123
```

Claude opens that document, clicks into the editor, and types the text. The integration needs a direct Anthropic plan (Pro, Max, Ultra, Team, or Enterprise) and a `/login` sign-in, and it isn't supported when you authenticate with an API key.